# Worked Example: One Message Through the Zoom Plugin's `Chat` Component

The file `skills/video-sdk/web/examples/chat.md`, part of the partner-built Zoom plugin in anthropics/knowledge-work-plugins, defines `export const Chat: React.FC<ChatProps>`. This TypeScript React component targets the Zoom Video SDK for Web. It draws `VideoClient` and `ChatPrivilege` from `@zoom/videosdk`, accepts a `client` prop typed as `typeof VideoClient`, and calls `client.getChatClient()` for its chat client.

Messages are described by this interface:

```typescript
interface ChatMessage {
  id: string;
  message: string;
  sender: { userId: number; name: string };
  timestamp: number;
  isPrivate: boolean;
}
```

Besides the message list, the component tracks the input value, the receivers, the privilege (starting at `ChatPrivilege.All`) and the selected receiver, a `number | null` that starts as null.

Suppose a message arrives with `message` set to `Hello!` and `isPrivate` set to true. The `isPrivate` flag in the payload is what identifies a private chat message, and the rendering code reads it twice:

```typescript
<div key={msg.id} className={`message ${msg.isPrivate ? 'private' : ''}`}>
  <span className="sender">{msg.sender.name}</span>
  {msg.isPrivate && <span className="private-badge">(private)</span>}
  <p className="text">{msg.message}</p>
```

The outer element therefore gains the `private` CSS class, and the badge "(private)" appears after the sender's name. A message with `isPrivate` false would get neither.

Adding the message changes the `messages` state. A `useEffect` that depends on `messages` responds by calling `messagesEndRef.current?.scrollIntoView({ behavior: 'smooth' })`, which scrolls to the newest entry.

To reply, the user types in the input and presses Enter. The key handler tests `e.key === 'Enter' && !e.shiftKey`, and when the test passes it calls `e.preventDefault()` and sends the message. Holding Shift while pressing Enter fails the test, so that keystroke sends nothing.